A customer-success manager at a survey-analysis company has an announcement drafted: "Your Claude requests are no longer retained." The admin accepted Anthropic's terms this morning, and the manager wants to send it now.

It's too early. On Claude Platform, Claude Platform on AWS and Claude Models on Google Cloud (Anthropic managed or Google managed), setting up zero data retention (ZDR) for end customers, the company's own clients, takes three steps:

1. Get the Platform Zero Data Retention terms in the Verification Portal.
2. Have an admin accept them.
3. Check eligibility, mark eligible end customers, and move their traffic.

The company has finished only two. It shouldn't tell end customers that ZDR applies until access is on and it has recorded that they're eligible, marked them, and moved their traffic. The announcement waits for all four conditions, and it goes only to eligible clients.